An hour after teachers link their accounts, Kwame's school portal starts failing on Zoom calls. Zoom User OAuth access tokens last 1 hour, and the Zoom plugin's Express.js example in Anthropic's knowledge-work-plugins repository deals with that through a helper, `getValidToken(userId)`. It refreshes when the token has expired or will expire within a minute, and otherwise returns the stored one:

```javascript
async function getValidToken(userId) {
  const tokens = await getStoredTokens(userId);

  if (tokens.expiresAt < Date.now() + 60000) {
    const credentials = Buffer.from(
      `${ZOOM_CLIENT_ID}:${ZOOM_CLIENT_SECRET}`
    ).toString('base64');

    const response = await axios.post(
      'https://zoom.us/oauth/token',
      `grant_type=refresh_token&refresh_token=${tokens.refreshToken}`,
      {
        headers: {
          'Authorization': `Basic ${credentials}`,
          'Content-Type': 'application/x-www-form-urlencoded'
        }
      }
    );

    await storeTokens(userId, {
      accessToken: response.data.access_token,
      refreshToken: response.data.refresh_token,
      expiresAt: Date.now() + (response.data.expires_in * 1000)
    });

    return response.data.access_token;
  }

  return tokens.accessToken;
}
```

After a refresh, the helper saves both the new access token and the refresh token that came back in the response, along with a new expiry time.